**Metaview (Claude marketplace plugin)**

Metaview is listed in the Claude marketplace on claude.com as a plugin that can be added to Claude. It describes itself in a single line: "The AI platform for recruiting." The entry sits at claude.com/marketplace/plugins/metaview and carries an "Add to Claude" link, a short description of what the plugin does with recruiting data, and a list of its tools.